**Permission policy ranking in the Enterprise Admin Console**

Permission policies in the Enterprise Admin Console, which Anthropic hosts for managing Claude Desktop 3P, give one group settings that differ from the organization's. They are ranked in the order shown under **Organization settings > People > Permission policies**, and you drag them to change the ranking. When a user has several policies, most settings come from the highest-ranked policy that sets them. If none of the user's policies sets a value, the organization-wide setting applies. Connection, model settings, managed MCP servers, plugin marketplaces and a few others follow their own rules.